# Code review: a Python handler that drops local session IDs too eagerly

The function under review processes errors from the Claude Compliance API's local session endpoints, which cover sessions that run on users' machines. It receives the HTTP status and the parsed JSON body.

```python
def handle_error(status, body, session_id, queue):
    if status == 404 and body["error"]["type"] == "not_found_error":
        queue.remove(session_id)
```

**Finding.** Matching on status and `error.type` is normally right for this API, but here two responses share both values. `Local session not found.` and `Local sessions are not available.` are each a 404 `not_found_error`, distinguishable only by message. The second one means the endpoints, the list endpoint included, are unavailable to the parent organization. It arrives whatever ID is sent, can be temporary, and is unaffected by any customer-side key, scope, or setting. During such a period this code would empty the whole queue.

**Revision.**

```python
def handle_error(status, body):
    error = body["error"]
    if status == 404 and error["type"] == "not_found_error":
        if error["message"] == "Local sessions are not available.":
            return "keep_queue"
        if error["message"] == "Local session not found.":
            return "check_list"
    return "unhandled"
```

For `check_list`, the caller looks for the ID in `GET /v1/compliance/apps/sessions/local`. An unlisted session has aged past retention or is no longer in an organization the key can read. Its transcript cannot be retrieved, and the ID leaves the queue.

For `keep_queue`, when every call including the list gives that message, the caller holds on to the IDs and tries again on the next scheduled run. Log the `request-id` response header, since a persistent failure goes to your Anthropic representative along with that value. Messages might be reworded over time, so the `unhandled` branch deletes nothing.